Overwriting an existing memory file is acceptable in one command and ruled out in another. If Claude asks to write new content to `/memories/plan.txt` and that file exists, your application may replace it or follow the reference behavior and answer `Error: File /memories/plan.txt already exists`. If Claude asks to move a different file onto that path, the application should not overwrite and should answer `Error: The destination /memories/plan.txt already exists`. The flexible command is `create`, which Claude's tool description presents as one that "creates or overwrites". The strict one is `rename`. Both belong to the client-side memory tool of the Claude API.